**Q: I want to reuse the button component from the email-agent demo's actions feature (Claude Agent SDK). What do I pass in, and what does it give my click handler?**

The component is `ActionButton`, which the Actions Specification (v2) places in `client/components/ActionButton.tsx`. It is written in TypeScript and takes three props, two required and one optional:

```typescript
interface ActionButtonProps {
  action: ActionInstance;
  onExecute: (instanceId: string) => void;
  loading?: boolean;
}
```

`action` is the action instance, meaning a template the agent has filled in with parameters. `onExecute` is your callback, and `loading` can be omitted. The click handler is `onClick={() => onExecute(action.instanceId)}`, so your callback receives the instance ID string and not the whole action object. The button doesn't send anything over the WebSocket itself; the parent does that inside `onExecute`.